The Windows message loop is what the Zoom plugin's video-sdk/windows skill labels the most common issue for developers using the Zoom Video SDK for Windows. By the skill's account, a missing message loop causes 99% of "callbacks not firing" problems. The skill explains that the SDK uses the Windows message pump for callbacks, so without the loop they are queued but never fire. Its guide on the subject is `troubleshooting/windows-message-loop.md`.